The two kinds of Files API store on a self-hosted Claude Managed Agents server, buckets and directories, give different results once the server has moved to another store. An earlier bucket stays readable on the condition that the server still has access to it. An earlier directory doesn't: its files return a `500` error until the store is changed back. In both cases the files remain in their first store, so the operator keeps it. The Files API is in preview on self-hosted servers, and directories are an option for servers on one host.